Last month Arjun, a backend developer, linked his team's issue tracker to Claude on claude.ai. When he codes in the terminal, though, he still pastes issue descriptions in by hand, assuming the link only works in the browser.

It reaches further than that. The link is a connector, which gives Claude tools for finding information and taking actions in an outside service. Connectors added in claude.ai carry over to Claude Code, and that holds in both places he might work: the terminal and cloud sessions.

One condition applies: Arjun must sign in to Claude Code with his Claude account, the one that holds the connector. He can confirm the tracker is connected by checking his list at claude.ai/customize/connectors/yours, where a connected entry has no **Connect** button. Signed in that way, he can ask Claude Code something like "Summarize the open issues assigned to me."